**Q: Our team has two component libraries, and one of them only exists as design files. I assume Claude Design takes just one system, and only from GitHub?**

Both assumptions are mistaken. Anthropic rebuilt the design system import in Claude Design to give more flexibility and increase precision, and users can bring in one or several design systems. They can come from a GitHub repo, from design files, or from raw uploads, so a library held as design files is a supported starting point. After the import, Claude builds with those components in Claude Design. According to Anthropic, it also checks its output against the design system and makes corrections before the user sees the result.